Claude for Life Science Teams is Anthropic's solution offering for life sciences, presented at claude.com/solutions/life-sciences. Its tagline is "Chase the science that was out of reach." According to Anthropic, Claude works through problems alongside a team and supplies full citations and audit trails as it does so. The span of work that Anthropic describes begins at a team's first hypothesis and ends at the final submission.